**Q: Who names CAISey threads, and why do some show up as "New Chat"? I'm asking about the ones that Claude for Financial Advisors creates.**

A: CAISey, CAIS's assistant, does the naming itself. According to `ask-caisey.md` in Anthropic's Claude for Financial Advisors plugin, CAISey names a thread from its first question and may rename it when the thread is continued. A thread whose first answer looked nothing up gets no name at all, and it shows in the advisor's history as "New Chat", like an empty chat. The file gives this behavior as the reason for two rules: an opening question always names its subject, and a thread is never found by its name.